# Worked example: answering questions in a Claude Code channel

An engineer acting as the team's champion, the person colleagues ask about Claude Code, has posted that Claude found a race condition. Three questions follow in the thread.

**Colleague A:** How did you get it to find that race condition?

**Champion:** I asked this, and it traced two unjoined promises in the scheduler. Try the same phrasing on your test.

```
The test in @tests/scheduler.test.ts is flaky — figure out why.
```

The reply contains the prompt itself. Anthropic's Claude Code champion kit holds that colleagues learn more from running a real prompt against their own problem than from any description, and they can act on it immediately. The prompt also shows an @-mention, which points Claude at a path. Here the path is a file, but a directory such as `@src/components/` works too.

**Colleague A, later:** I tried it on my test and the fix was wrong.

**Champion:** Paste the failing test or the error message back to Claude. That is far more effective than rephrasing what you asked.

Again the champion names the one action that unblocks the person. A link to documentation is less useful in the moment, and anyone who needs depth will find it later.

**Colleague B:** Is this just autocomplete?

**Champion:** No. Give me two minutes and I will show you live. Pick a file you do not know and Claude will explain it, or we can have it trace a bug across services or draft a migration plan.

Each of those tasks requires reasoning across the repository, which completing a single line does not.